**Organization-level credentials in the Anthropic Terraform provider**

Admin API keys are organization-level credentials for the Anthropic Terraform provider. So are federation tokens and login tokens whose only OAuth scope is `org:admin`. A provider block that authenticates with one of them can't set `workspace_id`, the optional argument that checks the workspace on the Claude API. Such a block keeps the required organization pin:

```hcl
provider "anthropic" {
  organization_id = "00000000-0000-0000-0000-000000000000"
}
```